A product designer on an Ultra plan is assembling a portfolio from things she has made in Claude. Some will go onto her Claude profile, the beta page for sharing artifacts, and some won't.

A profile holds up to 100 artifacts, with exclusions. The dashboard she built in her employer's Team organization is out, because artifacts from Team and Enterprise organizations can't be added. Her copy of a friend's color picker qualifies only if the original is public or she was invited to edit it. Some older copies can't be added, and neither can some artifacts that other people edited. For the mood board that two collaborators can still edit, she may need to remove their access first and then try adding it.